**Q: If Sentry's Seer agent was already finding root causes and suggesting fixes, why bother making it write the fix as well? Wasn't the hard part done?**

A lot of work remained after the diagnosis. Even with a root cause and a suggested fix from Seer, Sentry's AI debugging agent, developers still had to context-switch into their codebase, plan the implementation, write the code and open a pull request. Anthropic's case study on Sentry identifies that handoff from diagnosis to resolution as the place where time and momentum were lost, so Sentry wanted to turn Seer's analysis into a finished PR automatically. Indragie Karunaratne, Sentry's Senior Director of Engineering, AI/ML, put it this way: “Turns out telling developers what’s wrong with their code isn’t enough: they want you to fix it too.”